A finance systems administrator needs the key Claude uses for a reporting service to cover one more path. She would like to edit the existing entry so that scripts pointing at it keep working.

Update Bundle Credential in the beta Claude Tag API does this, and the credential keeps its identifier:

```
POST /v1/organizations/claude_tag/bundles/{bundle_id}/credentials/{credential_id}
```

Fields she omits stay unchanged. If the API refuses any one field, none of the fields in the request is stored.

Her edit has an extra requirement. The secret must be included whenever an update lets the credential match requests it did not match before, and a new path is such a case. The same holds for changing a setting in `auth`. She also checks `read_only` on the credential: when it is true, the change is made in claude.ai.